**We rolled out Claude Desktop on 3P and never configured a folder allowlist. I assumed that meant nobody could attach folders until we did. Is that right?**

It's the opposite. When `allowedWorkspaceFolders` is unset in the managed configuration, users of Claude Desktop on third-party (3P) can attach folders that they have OS-level access to, just as in standard Claude Desktop. There is one built-in limit: the Claude tab refuses protected folders, such as `~/.ssh` and the app's own data folder. To narrow what users can attach as workspace folders, set `allowedWorkspaceFolders` to a list of root paths. To block attaching entirely, set it to the empty list `[]`, which also stops Code sessions from starting.